Some tasks span several codebases, such as updating a library and the application that depends on it. One Claude Managed Agents (beta) session can hold them all, because multiple GitHub repositories per session are supported. The rule is one entry per repo: add a separate object of type `github_repository` to `resources` when creating the session. In Python:

```python
import os

session = client.beta.sessions.create(
    agent=agent.id,
    environment_id=env_id,
    resources=[
        {
            "type": "github_repository",
            "url": "https://github.com/owner/library",
            "authorization_token": os.environ["GITHUB_TOKEN"],
        },
        {
            "type": "github_repository",
            "url": "https://github.com/owner/app",
            "authorization_token": os.environ["GITHUB_TOKEN"],
        },
    ],
)
```